**Is there a Claude plugin that can turn a real place, like an actual mountain, into terrain for my game?**

Yes. The Claude marketplace lists a plugin called 3D Terrain Design for Games, and its purpose is putting a real mountain, island or canyon into a game. You name the place you want, and you get its landscape for one of three game engines: Unity, Unreal Engine or Godot. If you were building a level in Godot set on a particular island, for example, you would give the island's name and receive that landscape for Godot. The marketplace page for 3D Terrain Design for Games has an "Add to Claude" button.